**Turning on OpenTelemetry tracing for the Anthropic PHP SDK**

OpenTelemetry describes work as spans, which are timed records of single operations, and a tracer provider is the object that creates them and hands them to an exporter. The Anthropic PHP SDK (`Anthropic\Client`) can produce spans for Claude API calls. Order matters: the tracer provider has to be registered before the first call you want traced.

The setup below writes every span to the console.

```php
use Anthropic\Client;
use OpenTelemetry\API\Trace\Propagation\TraceContextPropagator;
use OpenTelemetry\SDK\Sdk;
use OpenTelemetry\SDK\Trace\SpanExporter\ConsoleSpanExporterFactory;
use OpenTelemetry\SDK\Trace\SpanProcessor\SimpleSpanProcessor;
use OpenTelemetry\SDK\Trace\TracerProvider;

$tracerProvider = new TracerProvider(
    new SimpleSpanProcessor((new ConsoleSpanExporterFactory())->create()),
);
Sdk::builder()
    ->setTracerProvider($tracerProvider)
    ->setPropagator(TraceContextPropagator::getInstance())
    ->buildAndRegisterGlobal();

$client = new Client();
```

1. Build the provider. `ConsoleSpanExporterFactory` creates the console exporter, `SimpleSpanProcessor` wraps it, and `TracerProvider` takes the processor as its argument.
2. Pass the provider to `Sdk::builder()` with `setTracerProvider()`.
3. Add a propagator, the component that carries trace context between services. OpenTelemetry for PHP registers none when it is built in code, so the chain names `TraceContextPropagator::getInstance()` explicitly.
4. Finish with `buildAndRegisterGlobal()`, which makes the configuration the global one.
5. Create the Anthropic client. With a globally registered provider, a plain `new Client()` is all this step needs, and no tracing argument is passed.